After adding the company's private certificate authority for the signing service, a developer at a bookstore chain expects the token server to be covered as well. It is a separate matter. A self-hosted Claude Managed Agents server with `inference.credentials.supplier: oauth_exchange` configures its two endpoints independently, for both authentication and trust.

The assertion callback, which returns a signed assertion, uses `inference.credentials.assertion.auth.type` (required, either `mtls` or `bearer_file`) and `assertion.auth.ca_file`. The OAuth token endpoint uses `inference.credentials.exchange.auth.type` and `exchange.ca_file`. Each `ca_file` is the path of a PEM file listing the certificate authorities that the server trusts for that endpoint. Once `exchange.auth` is set, `exchange.client_id` becomes required.

```yaml
inference:
  credentials:
    assertion:
      auth:
        type: bearer_file
        token_file: /secrets/callback-token
        ca_file: /certs/bookstore-ca.pem
    exchange:
      client_id: stock-agents
      ca_file: /certs/bookstore-ca.pem
      auth:
        type: client_secret_basic
        secret_file: /secrets/client-secret
```

The second `ca_file` sits directly under `exchange`, not under `exchange.auth`.